**Q: How do I check from Terraform whether spans are actually reaching my Anthropic OpenTelemetry destination?**

Use `delivery_health.traces` on the `anthropic_telemetry_destination` data source in Anthropic's Terraform provider. It gives the most recent results of span deliveries to the destination in three strings:

- `last_error` describes the most recent failed delivery, and is `null` if no delivery has failed yet.
- `last_error_at` is the time of that failure, and is null until a delivery first fails.
- `last_success_at` is the time of the most recent successful delivery, and is `null` if no delivery has succeeded yet.

All three are read-only.